**Security Considerations for MCP authorization**

Security Considerations is the set of normative security requirements attached to the Model Context Protocol (MCP) authorization specification, version 2026-07-28. Implementations of the specification MUST follow them. The requirements cover these topics:

- token audience binding and validation
- token theft
- communication security
- authorization code protection
- mix-up and confused deputy attacks
- open redirection
- Client ID Metadata Document security